A booking assistant on the Claude API might have one tool that charges a card and a dozen that only look things up. If its request runs into the structured outputs complexity limits, or fails with `Schema is too complex for compilation.`, start by asking which tools cause real trouble when their input breaks the schema. The payment tool qualifies and the lookups probably don't, so for those you can trust Claude to follow the schema naturally. Only the critical tools keep strict tool use, the schema enforcement enabled with `strict: true`.